The clinical-trial-protocol skill, which Anthropic publishes in its anthropics/life-sciences repository to generate clinical trial protocols, lists LOCF (last observation carried forward) among the primary approaches to missing data but attaches a warning. It calls LOCF "Generally NOT recommended unless field standard". The skill also notes the assumption behind the method: LOCF assumes no change after a participant drops out.